# Glossary for companies that offer Enterprise Frontier Safeguards to their customers

**End customer.** When your company builds on Claude and offers Enterprise Frontier Safeguards (EFS) to its own customers, those customers are called end customers. Most of the requirements for serving them change with the kind of offering they use.

**Classification.** An offering is either promptable or non-promptable. The label attaches to each offering individually, so two offerings from one company can carry different labels. It settles two matters: which end customers may receive EFS through that offering, and how many user profiles the offering needs.

**Promptable offering.** EFS is available here only to eligible end customers, and eligibility has to hold at the moment you first serve them. Anyone else who uses the offering can still be served, under standard data retention and human review instead of EFS.

**Non-promptable offering.** On Claude Platform, EFS can extend to every end customer of such an offering. Eligibility is demanded only of those who store their own safety data and review their own Safety Cases. On a cloud platform, a category that includes Claude Platform on AWS, your account team tells you which requirements apply, and you ask before creating user profiles.

**User profile.** Requests are attributed to a user profile by sending its ID on each request. For a non-promptable offering on Claude Platform, one profile marked as non-promptable can stand for all end customers apart from those who must be eligible. Each of those receives a separate profile.

**Zero data retention (ZDR).** The promptable and non-promptable requirements above concern EFS. Work on ZDR has a different first step, which is checking which end customers are eligible.